Classify, extract, split and workflow runs each have both a cancel tool and a delete tool in one document plugin for Claude. The pairs are `cancel_classify_run` with `delete_classify_run`, `cancel_extract_run` with `delete_extract_run`, `cancel_split_run` with `delete_split_run`, and `cancel_workflow_run` with `delete_workflow_run`. Edit runs and parse runs are covered by `delete_edit_run` and `delete_parse_run`, and files by `delete_file`. These eleven tools are part of Extend, listed in the Claude marketplace.